**Worked example: matching Java questions to the MSApps Java LSP plugin**

Suppose a developer has added MSApps Java LSP, the Claude marketplace plugin from MSApps, and is working on a Java project. The plugin gives Claude real-time code intelligence for Java by way of jdtls, the Eclipse JDT Language Server. It includes a skill named java-lsp, whose description tells Claude to use it whenever Claude "needs semantic intelligence on Java source". The description lists five kinds of need, and each can be paired with a question the developer might ask.

1. "Which compile errors does this file have?" This falls under compile errors.
2. "What type does this variable have?" This is a request for type info.
3. "Where is this method defined?" Go-to-definition covers it.
4. "Where else is this class used?" Find-references covers it.
5. "What calls this method?" This is call-graph context.

All five questions match cases for which the java-lsp description says the skill should be used. The developer could also name the tooling directly, since the skill's trigger phrases include "Java LSP" and "jdtls". A request such as "use jdtls to check this file" contains one of those phrases.

The skill is one of two parts of the plugin. The other is a component named java, and the marketplace listing states that it runs on the user's computer. In this example, that is the developer's own machine.